**Worked example: an illustrator maps her AI touchpoints**

Mara, a freelance illustrator, is taking the Claude Academy course "AI Fluency for Creative Work" and has reached the lesson "AI roles as Delegation outcomes". Its exercise, "Where Your Practice Actually Sits", asks her to chart where AI really turns up in her practice and afterwards to rehearse how a boundary could quietly be crossed.

**Mapping.** She lists her touchpoints, the moments when AI enters her process. For each one she checks whether AI-generated material appears in the final work her audience encounters. Talking through a brief with an AI leaves nothing generated in the finished drawing, so it falls on the side that holds No AI, Consultant and Tool Builder. A generated texture that stayed in a published poster falls on the other side, with Co-Creator and Medium.

**Rehearsing.** Mara imagines a generated placeholder background that survives a rushed deadline and ships in the final file. Without any deliberate choice, that project would have crossed the line.

**Reflecting.** The lesson's reflection asks whether anything in the map came as a surprise and whether she had been not-looking on purpose. Mara admits that she had avoided thinking about the poster texture. It then asks which role was most comfortable to claim, which one she would hesitate to say aloud to a client or peer, and what lies behind that hesitation. Consultant felt easy to her. Co-Creator was harder to say, because she had never told clients about the texture.